Amara handles participant outreach for a healthcare scheduling startup's research group. She needs to write an invitation, correct the wording in a study's standard email, stop a campaign that is no longer needed, and look at a participant's email activity. She would like to do this from her AI assistant.

The Rally MCP plugin, found in the Claude marketplace as rally-mcp, lists four messaging tools:

```
draft_message
edit_study_message_template
cancel_message_campaign
get_participant_email_activity
```

Their names match Amara's tasks in order: drafting a message, editing a study's message template, cancelling a message campaign and getting a participant's email activity. These tools come from Rally's MCP server, which the listing describes as designed for research teams who want to work without leaving their AI environment.